Where a picture lives suggests how to hand it to the Claude API. Bytes that the application holds can be encoded and placed in the request itself, using source type `base64`. A picture already hosted on the web can be referenced by address with source type `url`. One uploaded earlier to the Files API is named by its `file_id` under source type `file`. All three go in the `source` field of an `image` content block. On Amazon Bedrock and Google-managed Claude Models on Google Cloud, `base64` is the sole option. This Python block uses an upload result named `file_upload`:

```python
{"type": "image", "source": {"type": "file", "file_id": file_upload.id}}
```